A sales-research agent runs for hours and relies on the Claude API to shrink its context as the session grows. Its developer reasons that if old content is being summarized or cleared, the history has changed, and Claude's earlier reasoning must be failing verification. She drafts a ticket to turn those features off.

The ticket is unnecessary. The preserved-thinking check, which verifies thinking blocks replayed from earlier turns, runs on the request as the client sent it. Anything the API adds or rewrites server-side falls outside it. That covers server-side compaction, context editing, thinking clearing and text that the API injects itself. The agent can keep using these features. To find real causes of dropped thinking, she should compare the requests her own code sends from one turn to the next.